**Specification: a refusal dashboard for a Claude Platform application**

An operations group wants one dashboard that shows how often Claude refuses the company's requests. A refusal is the response that the Claude API gives to a refused request. Three of its properties shape the dashboard.

**Record layout.** A refusal is described by its fields and by when it arrives. The collector should be written against the documented fields, and its author should learn the documented timing before choosing the point in the code where a refusal is counted.

**Grouping.** Each refusal has a refusal category, and every value of that category covers a defined scope. Anthropic's reference gives two more things per value: which models return it, and how a developer should handle it. The dashboard therefore groups by category value and by model, and each row points to the handling advice for its value. When a service changes models, the owner rechecks which values the new model returns.

**Coverage.** A collector attached to only one code path can miss refusals, because they can also show up in four Claude Platform features:

| Feature | Task for the collector's author |
|---|---|
| Batches | Read how a refusal shows in batches |
| Threads | Read how a refusal shows in threads |
| Compaction | Read how a refusal shows in compaction |
| Managed Agents | Read how a refusal shows in Managed Agents |

The appearance of a refusal is specified for each of the four, so the collector follows the description for the feature that it monitors. The dashboard is accepted once every feature that the company uses feeds it.